# Troubleshooting: messages fail in an SSH remote session (Claude Desktop on 3P)

In an SSH remote session, Claude Desktop on third-party (3P) shows the interface while Claude Code runs on a remote host and sends model requests from there. When messages fail, check these causes.

**The first message fails and the second works.** On a Linux host that needs a proxy, this pattern fits a proxy defined in the SSH user's login shell, for example in `/etc/profile.d`. Claude Desktop 20.3155.0 or later picks up the login shell's proxy and certificate variables only after a message has failed to connect and the user sends another. It ignores them entirely when Claude Code managed settings on the device or host set a proxy or certificate variable. To avoid the failed message, set `HTTPS_PROXY` under `env` in the SSH user's `~/.claude/settings.json` or in the host's managed settings. A project's settings are the wrong place. If these are the host's first managed settings, add `parentSettingsBehavior` set to `"merge"`, or they replace the policy that Claude Desktop supplies for sessions there.

**Messages worked earlier and now fail.** If the session uses an AWS or Google sign-in kept on the host (20.12914.0 or later, Linux or macOS), it may have expired. Claude Desktop can't renew it, so sign in on the host again. Confirm too that the host can reach the hosts that the sign-in uses.

**The host has an instance role or service account, yet messages fail.** With a sign-in on the host, Claude Code doesn't fall back to either when no fitting AWS profile or Google credentials file exists. Prepare the profile or file.